**Two features, one question about reasoning**

A construction software company is adding two features on `claude-opus-5-6`. One tags each site photo caption as "plumbing," "electrical," or "framing." The other works out material quantities and traces why a schedule slipped. The lead developer wonders where letting the model reason first will pay off.

Thinking, the work Claude does before it answers on the Claude API, helps most when the answer depends on steps. Math, coding, analysis, and agent work are of that kind, so the quantity calculations and the schedule analysis are where to expect a gain. The caption tagger produces a short label. Labels and lookups gain little from thinking, and Claude thinks little about them.

Her evaluation time is best spent on the multi-step feature, with no expectation that thinking will noticeably improve the tags.